**Q: I allowlisted a plugin's local MCP server in the Enterprise Admin Console's Claude Code JSON using `${CLAUDE_PLUGIN_ROOT}` in the path. It never starts. What's wrong?**

An `allowedMcpServers` entry that uses `${CLAUDE_PLUGIN_ROOT}` doesn't match. Write the `serverCommand` entry with the full path to the plugin's folder, which is in each developer's home folder by default.

How the path begins depends on the platform. On macOS and Linux, start it with `${HOME}`. On Windows, use forward slashes, and start it with `C:/Users/${USERNAME}` if that is the exact name of the home folder.

The path also includes the plugin's version. When the plugin updates, update the entry in the JSON on the **Claude Code** page so that it still matches the server's exact command.